An accountant's first question will be about an unsubstantiated deduction, and finding one now costs less than finding it in April. On that argument, Anthropic's small-business plugin has Claude report how many expenses lack a receipt, and what they add up to, next to the tax estimate. The figures come from Expensify, used only for reading and only if connected, within the tax-prep skill.